A customer who wants an alert when any of its own customers' costs exceed 30% of revenue, or who wants to watch for new service adoption across engineering teams, could describe that goal in plain English and have Claude build the complete automation. Anthropic's case study of Pelanor, a FinOps platform for understanding cloud spending, described this custom monitoring feature as launching in August under the name Agent Composer.